The operations dashboard at a property-management firm used to update whenever the hosted Claude Managed Agents service called the firm's HTTP endpoint with news about a session. After the maintenance-ticket agent moved to a self-hosted server, the endpoint went silent, and the developer spent an afternoon checking firewall rules.

Those callbacks were webhook notifications, and a self-hosted Claude Managed Agents server sends no webhooks. No network change will bring them back.

Two mechanisms take their place. To track what a session is doing, the dashboard follows it on the event stream, which is the same stream that the hosted service uses and works with the SDK. To pick up jobs, the firm's workers poll for work. The developer can move the dashboard's update logic out of the webhook handler and into code that reads session events.